**Materials to provide when creating a Claude skill through conversation**

Creating a Claude skill through conversation includes sharing materials that show your approach, if you have them. Upload the templates you use, examples of work you are proud of, brand guidelines you follow, and data files you reference. You can also mention any connected tools Claude should use. A skill is the playbook Claude later refers to when you need that type of help.